**Choosing the label people see at sign-in**

Desmond is connecting a subsidiary's Okta app to his university press's Claude parent organization. Out of habit he is about to label it "idp2-temp", the way he names test servers.

A clearer label serves him better. With multiple identity providers, in beta for parent organizations enrolled in centralized management on Enterprise plans and Claude Platform, he selects "Add identity provider" on the **Identity providers** tab and gives it a distinct name users will recognize, such as "SubsidiaryCo Okta". An identity provider is one single sign-on application in an identity service.

The name isn't only for admins. When users at a domain can choose between two or more identity providers, the sign-in page can show it to anyone who knows the domain, even without an account. To rename it later, Desmond opens the identity provider's page and selects the pencil icon next to its name.